Link statuses in the Claude Console correspond one to one with `connection_status.type` from `GET /v1/user_profiles/{id}` in Claude Platform OAuth (beta).

| Console | API value | Meaning |
| --- | --- | --- |
| **Linked** | `connected` | A connection to your app is active |
| **Unlinked** | `disconnected` | The profile was linked, and its connections have ended |
| **Not linked** | `not_connected` | The profile has never been linked to your app |

In the Console, these statuses and the **Unlink** action are visible only to members with the Admin role.